# Two Channels for Failure in MCP Tasks

SEP-1686 (Tasks), a Model Context Protocol proposal created 2025-10-20, describes the experimental tasks feature that shipped in the `2025-11-25` specification. It is kept as a historical record, and the draft specification moves tasks into the `io.modelcontextprotocol/tasks` extension (SEP-2663). A task represents the execution state of a request: a requestor sends a request with task metadata, and a receiver executes it and reports its status.

The proposal separates failures into two mechanisms. **Protocol errors** are standard JSON-RPC errors that cover protocol-level problems. **Task execution errors** are failures of the underlying request, and they are reported through the task's status.

An internal error on the receiver belongs to the first group and MUST be returned with code `-32603` (Internal error). Whatever the protocol error, the receiver SHOULD attach a message that explains the cause.

In the second group, the request fails during execution and the task moves to `failed`. A later `tasks/get` call returns an ordinary JSON-RPC `result`, which SHOULD carry an `error` string with details:

```json
{
  "jsonrpc": "2.0",
  "id": 4,
  "result": {
    "taskId": "786512e2-9e0d-44bd-8f29-789f320fe840",
    "status": "failed",
    "keepAlive": 30000,
    "error": "Tool execution failed: API rate limit exceeded"
  }
}
```

One exception matters for tool calls. Some request types already have their own way to express an error, as `tools/call` does with `isError: true`. A task that wraps such a request should still end in `completed`, and the error information travels inside the result structure of the original request type. A `completed` status therefore does not by itself show that a tool reported success.